**Q: Am I right that Advantage Solutions wants more from Claude than making its own staff more productive?**

You are. Anthropic's case study says Advantage Solutions, a retail solutions provider serving consumer packaged goods brands and retailers, is also looking beyond internal productivity for its use of Claude. Chief AI Officer Bethany Miles said, "We see a lot of potential here." She described the reaction among Advantage's senior leaders this way: "It's really opened the eyes of our leadership team, who have been really impressed with what Claude and Anthropic can do." Her comments came as Advantage was scaling Claude Enterprise from a 150-person pilot to thousands of users across the company.